Upgrading a Messages API application to a newer Claude model can involve breaking changes and differences in how the model behaves. A developer who wants to be walked through that upgrade one step at a time can use the `claude-api` Agent Skill, bundled with Claude Code, and invoke its model migration subcommand:

```text
/claude-api migrate
```